Labeling wrapped tools by their origin is tempting, but some natural labeling schemes are not allowed when MCP server tools become custom tools on a Claude Managed Agents (beta) agent. Dot-separated namespaces such as `crm.find_contact` are out, as is anything with a space, since only letters, digits, underscores, and hyphens are permitted, up to 128 characters. Marking a tool with a leading `mcp__` is out too, because that prefix and `ant__` are reserved. `crm_find_contact` and `crm-find-contact` both satisfy these rules for the `name` field.